A developer building a recipe assistant on the Claude API notices that every answer takes a long time to finish. The responses open with a friendly introduction, explain the approach, list the recipe and close with a recap. She has been tuning her servers and wonders why nothing improves.

The delay comes from how a Claude model produces text: it writes output tokens one at a time. Each token that it skips comes off the time the request takes to finish, and thinking tokens count in the same way as visible text. Reducing output tokens is therefore a direct latency lever. For the recipe assistant, this means removing the introduction and recap and looking at how much the model thinks. The seconds saved depend on the model, the workload and traffic load, so she times the change and checks answer quality on an eval, a fixed set of scored test tasks.